**An insurance adjuster watching an empty panel**

Claims adjusters hand a storm-damage file to an agent built on the Claude API. The agent pulls the policy, looks up repair rates and checks earlier claims, one tool call after another, while the activity panel stays empty. The developer's stopgap is to print raw tool names, which mean nothing to adjusters.

The application can ask Claude itself to report. The means is a turn-scoped system message: a system message that is scoped to a turn and that asks Claude for an update. Anthropic's thinking example "Reminding a quiet agent to send progress updates" shows the pattern. The application counts the tool-calling steps in which the agent said nothing, then sends that message. The update comes from Claude, so the developer has the agent's own words to place in the panel instead of function names.